**Three providers, three ways to prove the client**

An event-ticketing assistant connects to three OAuth 2.0 MCP servers. One registered the app without a secret, another expects the secret through HTTP Basic authentication, and the third wants it in the request body.

Claude Managed Agents (beta, header `managed-agents-2026-04-01`) handles each with an `mcp_oauth` credential in a vault, the user's credential collection. When the credential has a `refresh` block, Anthropic renews expired access tokens, and `refresh.token_endpoint_auth.type` says how that refresh call authenticates:

- `none`: a public client, matching the first provider
- `client_secret_basic`: HTTP Basic authentication with the client secret, for the second
- `client_secret_post`: the client secret in the POST body, for the third

Inside the `refresh` dictionary in Python, the third provider's setting reads:

```python
"token_endpoint_auth": {
    "type": "client_secret_post",
    "client_secret": "abc123...",
},
```